An Organization Owner on a Claude Team or Enterprise plan can limit which desktop extensions people in the organization are able to access, including extensions like 10x Genomics for the Claude Desktop App. The control sits in Admin settings > Connectors, on the "Desktop" tab, as a toggle named "Allowlist". The feature that this toggle turns on or off is called the Desktop Extension Allowlist.